**How to list a Plugin's installation settings with curl**

This procedure uses the Plugins API to see which members an organization-owned Plugin is for. It works for Claude Enterprise organizations, but not for Claude Platform (Claude Console) organizations or those with HIPAA readiness enabled.

1. **Get a suitable key.** Use an Admin API key that has the `read:plugins` or `read:org_audit` scope. A Compliance Access Key with `read:compliance_org_data` also works, though only while the Compliance API is enabled. Store the key in `ANTHROPIC_API_KEY`.

2. **Set the Plugin's ID.** Put it in `PLUGIN_ID`. Plugin IDs carry the prefix `plugin_`, as in `plugin_01JyHfbRkZvD1gW7oTqXc3Ne`.

3. **Send the request** to the List Plugin Installation Settings endpoint. The key travels as a Bearer token in the `Authorization` header.

```bash
curl https://api.anthropic.com/v1/organizations/plugins/$PLUGIN_ID/installation_settings \
    -H 'anthropic-version: 2026-10-21' \
    -H "Authorization: Bearer $ANTHROPIC_API_KEY"
```

4. **Keep the version header.** The command above leaves out `anthropic-beta: ce-plugins-2026-09-01`, which the endpoint accepts but does not demand. Any request lacking that beta header has to include `anthropic-version`.

5. **Read the results.** The `data` array lists the settings from the most recently created to the oldest.

6. **Fetch more pages if needed.** A page holds 20 items unless the `limit` query parameter asks for another size between 1 and 100. The response's `next_page` field is a string or null. When it holds a string, pass that token back in the `page` query parameter, which takes up to 2048 characters, to retrieve the following page.